A hotel chain's platform engineer schedules two independent jobs at midnight: one refreshes logged security events and the other compares them with live results. The comparison often finishes first and reports gaps that disappear later.

Order matters in the Security posture daily check, which uses the Compliance API on Claude Platform. Start each run after the day's daily re-read of the Activity Feed completes, so that late activities are stored. Then:

1. Call List organizations to get each linked organization's `uuid`.
2. Call the Security posture endpoint once for each organization.
3. Set aside activities and entries that cannot be compared.
4. Group each organization's remaining stored attestation activities by security control and take the newest by `created_at`, which leaves one activity per control, or none.
5. Give each remaining control a verdict: Match, Expected, or Look into.

The hotel chain's fix is to trigger the comparison from the re-read's completion.